More than one skill can activate for a single request to Claude, provided the skills address different aspects of it. Selection works by semantic understanding and contextual relevance, with the request compared against each skill's description, and it is not keyword matching. A skill here means a SKILL.md file of custom instructions for a task or domain. This account of skill invocation, which is not tied to a named Claude model version, is Anthropic's, from "How to create Skills: Key steps, limitations, and examples" (November 19, 2025).